**`ANTHROPIC_BASE_URL` gateways and MCP tool search**

When `ANTHROPIC_BASE_URL` points Claude Code at an LLM gateway, MCP tool search stays on by default, so MCP tool definitions are deferred and loaded on demand. Requests then include `defer_loading` tool fields and `tool_reference` blocks, and Claude Code expects the gateway to forward both along with the `anthropic-beta` header. Before v2.1.304, tool search was off behind a gateway unless `ENABLE_TOOL_SEARCH` was set to `true`, `auto`, or `auto:N`.